Halfway through a database migration with Claude Code, a back-end engineer loses track of which steps remain. She also notices an outdated instruction in a memory file that another memory file imports, and she wants to fix it.

Claude Code 1.0.94 added an answer to both. The new `/todos` command lists the current todo items. The `/memory` command, from that release, allows direct editing of all imported memory files, so she can use it to correct the stale line.

```
/todos
/memory
```

Her company uses Vertex, and 1.0.94 had an item for that as well: support for global endpoints. That support applies to supported models, not to every model.